**Q: Building a Safety Cases request for Claude on Google Cloud. URL, auth, permissions?**

For the beta Safety Cases API on Claude Models on Google Cloud (Anthropic managed), with the Compliance API turned on:

* **URL:** Take the base URL without the workspace and append the API's path, such as `/v1/compliance/review/cases`.
* **Auth:** Authenticate with your Google Cloud credentials.
* **Permissions:** The caller needs the IAM permissions for Safety Cases, and `roles/claude.admin` includes them.

Those permissions apply to every workspace, not to a single one, so limit who gets them. Send the `anthropic-version` header on each request. A 200 response when you list Safety Cases, even with an empty list, shows that the caller can list them.